**Tool handlers in the commerce-agents shopping agent**

Every tool of the shopping agent in anthropics/commerce-agents, Anthropic's repository of Claude-based commerce agents, has one handler, and those handlers work over the shared frame. The class containing them is subclassed, after which the subclass is handed on under the name `executor_class`. That class is `ShoppingToolExecutor`, and it lives in `executor.py` inside `shopping-agent/core`, the Python package `shopping_agent`.